**URL slug of a Claude directory connector listing**

The URL slug is the part of a Claude directory listing that determines the listing URL. It is locked, and it becomes permanent once the remote MCP server is published. A connector author can edit fields such as the tagline, description, icon, and display name from the submission detail page at claude.ai/directory/manage, but the slug is not among the editable fields.